**List organizations as the test for a Compliance API settings 404**

List organizations is the Claude Compliance API endpoint to check first when `GET /v1/compliance/organizations/{organization_id}/settings` returns 404. Verifying the ID there rules out two of the three causes: an organization that the key does not cover, and an ID that is not a valid UUID. If the known-good ID still gets a 404, the settings endpoint is not enabled for your parent organization. The fix in that case is to contact your Anthropic representative.